Knowing that a Claude Platform workspace has zero data retention (ZDR) doesn't tell you whether it can take a customer-managed encryption key (CMEK). The answer depends on which kind of ZDR it has. Under legacy zero data retention (Legacy ZDR), a key can't be attached. The kind of ZDR that does permit one is a beta feature called Enterprise Frontier Safeguards (EFS).